**Comparing the numeric codes in Zoom Client View events**

Four events in Client View, the full-page mode of the Zoom Meeting SDK for Web, report their state as numbers, and one number means different things in each. The values are listed by the zoom-meeting-sdk-web skill, which belongs to the partner-built Zoom plugin in Anthropic's knowledge-work-plugins repository. All four are received through `ZoomMtg.inMeetingServiceListener()`.

| Value | `onUserLeave` `reasonCode` | `onMeetingStatus` `status` | `onRoomStatusChange` status | `onNetworkQualityChange` `level` |
|---|---|---|---|---|
| 0 | OTHER | | | bad |
| 1 | HOST_ENDED_MEETING | connecting | | bad |
| 2 | SELF_LEAVE_FROM_IN_MEETING | connected | InProgress | normal |
| 3 | SELF_LEAVE_FROM_WAITING_ROOM | disconnected | Closing | good |
| 4 | SELF_LEAVE_FROM_WAITING_FOR_HOST_START | reconnecting | Closed | good |
| 5 | MEETING_TRANSFER | | | good |
| 6 | KICK_OUT_FROM_MEETING | | | |
| 7 | KICK_OUT_FROM_WAITING_ROOM | | | |
| 8 | LEAVE_FROM_DISCLAIMER | | | |

The ranges differ in both start and length. Leave reasons run from 0 to 8, meeting status from 1 to 4, the listed breakout room statuses from 2 to 4, and network level from 0 to 5. A 3 is therefore welcome news in a network event but signals a disconnection in a meeting status event and a closing breakout room in a room event.

Only the network level is a graded scale, which is why it can be tested with a comparison such as `data.level <= 1` to detect poor quality. Its payload has the shape `{level, userId, type: 'uplink'}`. The `onActiveSpeaker` event, by contrast, carries no status code; it delivers an array whose entries contain a numeric `userId` and a string `userName`.